Get Workspace Member, the Claude API endpoint that retrieves one user's membership in a Workspace, can be called from a shell with curl. The command puts the Workspace ID and the user ID into the URL through shell variables and adds two headers, one for the version and one for the API key.

```bash
curl https://api.anthropic.com/v1/organizations/workspaces/$WORKSPACE_ID/members/$USER_ID \
    -H 'anthropic-version: 2026-10-21' \
    -H "Authorization: Bearer $ANTHROPIC_API_KEY"
```